An analyst preparing a slide on AI in developer tooling needs measured results from one named company, with the numbers stated exactly. Anthropic's case study of Mintlify, a developer documentation platform, offers four headline figures achieved with Claude. Mintlify's AI assistant resolved 67% of documentation queries without human intervention. Engineering code output per engineer rose 3-4x. Documentation bugs and outdated content fell by 40%. Time-to-market for new features was 50% faster. The figures cover two kinds of work: the 67% and the 40% concern documentation, while the 3-4x and the 50% concern engineering output and the delivery of features. On the slide, the analyst should attribute all four to Anthropic's Mintlify case study, since that is where they were reported.